Watching and steering a team of agents calls for a view of what they are doing and a way to step in. One Code with Claude workshop app offers four such capabilities over a Claude Managed Agents session: a stream of every event, confirmation of gated tool calls, inline definition of outcomes, and the ability to tab into each sub-agent's thread. These are the features of the UI in Deal Desk, from Anthropic's `cwc-workshops` repository.